While backfilling Activity Feed history for a design-collaboration tool, an engineer finds older Access Transparency events with no log position. She needs a rule for which gaps are normal.

The position is `transparency_log_leaf_index`, the event's place in the transparency log (beta, for eligible customers, read through the Compliance API). Only two situations leave it off. One is a time when the organization is not enrolled in Access Transparency, either ahead of enrollment or in the gap from an un-enrollment to a re-enrollment. The other is an event recorded before the organization's log was created. Organizations that enrolled before the log was introduced will see this across their earlier history.

She can compare each event's date with the log's creation and the enrollment periods. A missing index after creation, during an enrolled period, is not expected.